**New here. How do I actually kick off a design in Claude? I can't find a button.**

Claude Design gives you two ways to start from a conversation. Just ask, with something like "Make a one-pager from this proposal," or select Output > Design in the message box. Claude builds the design beside your conversation, and you refine it there.

You can also begin in the Artifacts tab by picking a Design template. If your library appears instead, open it and select "Artifacts" if you see tabs. When the page shows no templates, click "New" in the top right.